Couples open a wedding-planning chat by stating their date and guest count, so the developer pins that first message at the top of the history forever. After a long chat is summarized, the summary goes in second place, and the next request fails with a 400.

The summary came from on-demand compaction, a Claude API beta (header `compact-2026-09-04`) that returns a signed `compaction` block replacing the messages it covers. The pinned message was among those summarized, and any summarized message left in front of the block produces the error `compaction_block_misplaced`.

The app has to remove exactly the summarized messages and put the block first in `messages`. Two layouts are valid: the block as an `assistant` message of its own, or the block as the first content block of the first message, whether that message's role is `user` or `assistant`.